**Space-level and team-level tools in the Spacefast plugin: a comparison**

The Spacefast plugin for Claude manages a team's Spaces once a user has connected a Spacefast account, and its tool names reflect both levels. Some refer to a Space and others refer to a team.

Tag tools show the pattern most clearly, because each of the three actions below comes as a matched pair:

| Action | Space level | Team level |
|---|---|---|
| Apply a tag config | `applySpaceTagConfig` | `applyTeamTagConfig` |
| Approve a tag revision | `approveSpaceTagRevision` | `approveTeamTagRevision` |
| Abandon a tag revision | `abandonSpaceTagRevision` | `abandonTeamTagRevision` |

Within each pair, the names differ only in the word "Space" or "Team".

The tools for teams, access and transfers divide along the same line, though not in matched pairs. On the team side are `acceptTeamInvitation` and `addSubTeamMember`. Four others name a Space: `approveSpaceAccessRequest` and `checkSpaceGrantAccess` concern access, while `acceptSpaceTransfer` and `cancelSpaceTransfer` concern transfers.

Domain and DNS tools mostly fall outside the Space and team naming. Of the four considered here, only `addSpaceCustomDomain` mentions a Space. The remaining three, `checkDomainAvailabilityBatch`, `applyDomainDnsRecordBatch` and `attachDomainDnsProviderZone`, are named for the domain.